Write a manifesto for an art movement, then make the artwork: this comparison describes how Claude is told to approach visual art in one of Anthropic's skills. The manifesto stands for an aesthetic movement rather than layouts or templates, and it gets interpreted through images, graphics, shapes, patterns, form, space, color and composition, with minimal text as a visual accent. Such a manifesto is called a design philosophy in canvas-design, the skill in the anthropics/skills repository that uses this approach.